It can be tempting to strip blank-looking thinking blocks from a Claude Messages API response before the next turn. Leave them in. Claude keeps its earlier reasoning when the complete response goes back, and every thinking block, empty or not, must be sent exactly as received. When an app returns tool results, the blocks are mandatory. In Python, with `first` as the earlier response from `claude-opus-5-6`, the assistant turn is `first.content`:

```python
messages.append({"role": "assistant", "content": first.content})
messages.append({"role": "user", "content": "And with a 10% tip?"})

second = client.messages.create(
    model="claude-opus-5-6",
    max_tokens=16000,
    thinking={"type": "adaptive"},
    messages=messages,
)
```